**If I recreate my thread with exactly the same `model` and `fallbacks` after a fallback answer, am I guaranteed to be back to small, incremental requests?**

There's no guarantee. On Claude API message threads (beta), recreating with unchanged `model`, `fallbacks`, and other parameters is a valid recovery, and it's the one that the SDK thread helper uses. The API stores the new thread only if the model you requested answers. From then on you can send just the new messages.

Should a fallback model answer again, that turn isn't stored either, and your next turn has to be another create request with the full conversation. Sticky routing, which might send later create requests for that conversation straight to the fallback model, can leave you uploading everything on every turn.